**`platform_workspace_rate_limit_updated` and other workspace configuration types**

`platform_workspace_rate_limit_updated` is a Claude Compliance API activity type that covers two events: a workspace rate limit being created and a workspace rate limit being updated. Its counterpart, `platform_workspace_rate_limit_deleted`, marks the deletion of such a limit. `platform_workspace_updated` means that a workspace was updated, and `platform_workspace_inference_data_retention_enabled` means that the zero data retention override was enabled for a workspace. All four are valid values for `activity_types[]` on `GET /v1/compliance/activities`.

```
GET /v1/compliance/activities?activity_types[]=platform_workspace_rate_limit_updated
```